Neither `external_key.failed` nor `external_key.recovered` is guaranteed when your key management service (KMS) has an outage or times out. These Claude Platform organization webhook events (beta, Claude API) follow refusals of a customer-managed encryption key, and an outage isn't one. A second gap opens when keys at several organizations start failing at about the same time. Then both events and Anthropic's notification emails might not arrive, because Anthropic or a cloud provider might be the cause.